The Description-Discernment loop, taught in Claude Academy's Teaching AI Fluency course, transforms interaction with AI from commands into conversations. A student working in this loop does not stop at a single prompt. The student carries on a sustained exchange and uses it to build shared context and understanding with the AI. That context is what the course says goes into building a cognitive environment, a setting where humans and AI work together effectively.